**A response doesn't prove that a Claude Tag environment is still valid**

An audit script that reads a Slack channel's settings and finds an `env_` ID learns what was stored, not whether that environment has changed since. The same holds for the model value. The reason is that the Claude Tag API, in beta and available only to Claude Enterprise organizations, checks `environment_id` and `model` solely when they are written, and keeps returning the stored value after any later change to the environment or model.